# Which Zoom Team Chat sample should you study?

The partner-built Zoom plugin in Anthropic's knowledge-work-plugins repository analyzes official Zoom Team Chat sample applications and says what each is best for. This guide covers three of them, all written in Node.js.

**Your bot calls an outside service and remembers its users.** Read unsplash-chatbot at github.com/zoom/unsplash-chatbot, rated intermediate. It finds images through the third-party Unsplash API, shows them in chat, stores user preferences and persists data with SQLite/PostgreSQL. The plugin's reference points to it for external API integration patterns.

**Your bot sits in front of a business system and must send alerts or collect decisions.** Read zoom-erp-chatbot-sample at github.com/zoom/zoom-erp-chatbot-sample, rated advanced. ERP stands for Enterprise Resource Planning, and this sample integrates with the Oracle ERP API. It adds notifications scheduled with cron, approval workflows and threaded conversations. The reference recommends it for enterprise integrations and workflows.

**Your bot is a complete application that owns its records.** Read task-manager-sample at github.com/zoom/task-manager-sample, also rated advanced. It is a full-featured task manager with CRUD operations, meaning create, read, update and delete. Tasks can be assigned, given due dates and moved through statuses, and they are kept in persistent storage. The reference recommends it for full application architecture.

| You want to learn | Sample |
|---|---|
| External API integration patterns | unsplash-chatbot |
| Enterprise integrations, workflows | zoom-erp-chatbot-sample |
| Full application architecture | task-manager-sample |